No type parameter to write, and a call that makes the round trip obvious: those are the reasons the Anthropic Go SDK has a preferred function for rebuilding request parameters from stored JSON. The more general `param.Override[T](any)` makes you spell out `T`. The preferred one takes the JSON and a pointer to the parameters:

```go
var params anthropic.MessageNewParams
if err := params.UnmarshalJSON(stored); err != nil {
	panic(err)
}
param.SetJSON(stored, &params)
```

It has been available since v1.20.0 and requires that version or a later one. Import `github.com/anthropics/anthropic-sdk-go/v2/packages/param` to call `param.SetJSON`.